# Design note: showing how an agent read its tool results

**Goal.** We want developers to see how Claude Sonnet 5.5 interpreted the data that a tool returned, in an agent built on the `anthropic` Python SDK.

**Where the interpretation appears.** With adaptive thinking, Claude Sonnet 5.5 may think before its first tool request and may think again after tool results arrive. The second kind is interleaved thinking, and no beta header is required for it. A debug view should therefore inspect every response in the loop, including the last one. In the Claude Cookbook's meetup example, the response to the tool results consisted of a new `thinking` block followed by a `text` block holding the final answer.

**What it can reveal.** In that example the user asked whether to move an outdoor London event indoors the next evening, and the `weather` tool returned `{'temperature': 62, 'condition': 'Cloudy'}`. The summarized thinking recognized these as current conditions rather than a forecast, and decided to be upfront about it. The answer then stated that limit plainly. A developer reading the summary learns that the tool did not supply what the question needed.

**When the run ends.** The loop continues to execute tools and send follow-up requests for as long as the stop reason is `tool_use`. A response with any other stop reason is treated as final; the Cookbook's ended with `end_turn`.

```python
if response.stop_reason != "tool_use":
    for block in response.content:
        if block.type == "thinking":
            print(block.thinking)
        elif block.type == "text":
            print(block.text)
```

**Constraints.** Requests need `thinking={"type": "adaptive", "display": "summarized"}`, since the default `"omitted"` leaves the thinking text empty on this model. The view must only read the blocks, because earlier assistant content has to be passed back unchanged on each follow-up request.